**How should I think about what a vault represents in Claude Managed Agents? Is it per service, like one for Slack? We're on Ruby.**

The Ruby SDK pattern shown here builds the vault around a person, with a service's credential stored inside it. This beta call creates a vault for a user named Alice and records that user's ID from your own system in `metadata`:

```ruby
vault = client.beta.vaults.create(
  display_name: "Alice",
  metadata: {external_user_id: "usr_abc123"}
)
puts vault.id # "vlt_01ABC..."
```

The returned vault has an ID shaped like `"vlt_01ABC..."`. Slack enters one level down: you pass `vault.id` to `client.beta.vaults.credentials.create` and store Alice's Slack OAuth credential there, with an `auth` hash of type `"mcp_oauth"`. A session attaches the vault through `vault_ids: [vault.id]`.